A documentation team wants its activity feed to separate "Claude looked at a file" from "Claude wrote one". Tomasz, who maintains the feed, has been guessing from the wording of Claude's replies, and the guesses are often wrong.

The structured answer is in the beta Messages response of the Claude API (`POST /v1/messages`). A content block of type `text_editor_code_execution_tool_result` holds one of four things in `content`: an error object, a view result, a create result or a str_replace result. The create result is identified by `type: "text_editor_code_execution_create_result"` and has a boolean field named `is_file_update`.

This plain Python works on the parsed JSON response:

```python
for block in response["content"]:
    if block["type"] == "text_editor_code_execution_tool_result":
        result = block["content"]
        if result["type"] == "text_editor_code_execution_create_result":
            print("create result, is_file_update =", result["is_file_update"])
```

Tomasz adds branches for the other three variants, including the error object, whose type is `text_editor_code_execution_tool_result_error`.